`anthropic_federation_issuer.github.id` and `anthropic_service_account.ci.id` are Terraform references, and a federation rule should use such references rather than literal ID strings. They make Terraform destroy the rule ahead of the issuer or service account. Order matters here: while an unarchived rule refers to either one, the Claude API can't archive it. In Anthropic's Terraform provider, the relevant arguments of `anthropic_federation_rule` read:

```hcl
issuer_id = anthropic_federation_issuer.github.id
target = {
  service_account = { service_account_id = anthropic_service_account.ci.id }
}
```